A monitoring service for multiagent Claude Managed Agents sessions (beta) should not expect a termination notice from a subagent that has simply finished, since that subagent goes `idle`. Termination does come for an advisor thread whose consultation is done, for workflow run threads the server archives by the run's end, and for any child thread that is archived or exhausts its retries. The webhook for those is `session.thread_terminated`. The primary thread never uses it; its end, session archival included, shows up solely as `session.status_terminated`.